**Tool handlers in the MCP Go SDK**

A tool handler in the Model Context Protocol (MCP) Go SDK, imported from `github.com/modelcontextprotocol/go-sdk/mcp`, is the function responsible for executing a tool's logic. A tool, in MCP terms, is a function that an LLM can call with user approval. The handler receives a context, the call request, and a typed Go struct that holds the tool's arguments. Three values come back from it: a `*mcp.CallToolResult`, a value of type `any`, and an `error`. The weather server's forecast handler is declared like this:

```go
func getForecast(ctx context.Context, req *mcp.CallToolRequest, input ForecastInput) (
	*mcp.CallToolResult, any, error,
)
```